An airline-crew scheduling vendor keeps three Rust deployments, each reaching Claude through a different cloud platform client. A planning meeting raises a question: which of them can run a hosted agent with its own environment and sessions, without switching clients?

That capability is Claude Managed Agents, a beta feature whose Rust SDK methods are found under `client.beta()`. Among the SDK's cloud platform clients, two carry those methods: `platforms::aws` and `platforms::google_cloud`. No other cloud platform client has them.

The deployments built on `platforms::aws` and `platforms::google_cloud` can therefore make calls such as `client.beta().agents().create(params)` and `client.beta().environments().create(params)`. If the third deployment uses any other cloud platform client, those calls aren't available to it, and the agent work has to be planned around a client that does have the methods.